**`admin` and other users' vaults**

`admin` on a self-hosted Claude Managed Agents server includes the ability to start a session with the vault of any user. Two precautions follow for the issuer entry's `roles` list. Map the role to exact group names, and choose only groups that you trust with every user's MCP tokens.

```yaml
roles:
  - group: cma-admins
    role: admin
```